Running shell commands and telling the model which mode it is in are two separate jobs in Claude's Python orchestration mode example, and each relies on an existing Claude API feature. Entry, refresher and exit notices for the mode are appended after the user turn as mid-conversation system messages, so the model and platform in use must support those. Shell commands are written by the model and executed on your own machine, unsandboxed. The tool behind them is the bash tool that Anthropic defines.